Over lunch, two coworkers at a travel agency disagree about who is behind the advertising-related data that Anthropic's websites store in a browser. One thinks that Anthropic sets all of it under its own name.

Anthropic's table of marketing cookies settles the argument. Every cookie listed there is a third-party cookie, meaning it comes from a company other than Anthropic, and every one has targeted marketing as its purpose. Six companies appear: Google (various Google Advertising cookies), Facebook, Reddit, TikTok, Twitter and Microsoft. The list contains no first-party marketing cookie, although Anthropic may update its tables from time to time.

Marketing cookies are not necessary to deliver Anthropic's Services. Either coworker can control how and when personal data is shared or used by clicking "Terms and policies > Privacy choices" in the footer of anthropic.com or by enabling global privacy controls in the browser.